A data engineer at a nutrition research lab has written two pieces: a dictionary describing the fields she wants, and a message containing a label image. She now needs the single call that hands both to Claude.

With the Claude API's Python SDK, that call is `client.messages.create`. The Claude Cookbook's vision-with-tools recipe passes the message list through `messages` and the custom tool, a schema Claude fills in when it calls the tool, through the `tools` list. It sets `max_tokens` to 4096 and uses `claude-opus-5-5`.

```python
from anthropic import Anthropic

client = Anthropic()
MODEL_NAME = "claude-opus-5-5"

response = client.messages.create(
    model=MODEL_NAME, max_tokens=4096, messages=message_list, tools=[nutrition_tool]
)
```

`message_list` is her user message with the image and prompt, and `nutrition_tool` is the `print_nutrition_info` definition. Even a single tool goes inside a list.